**Polling session status in Claude Managed Agents is getting old. Push option?**

Webhooks provide that. Claude Managed Agents can send notifications to an endpoint of yours when events happen in your Managed Agents resources. A change in a session's status is one such event, and it is the very thing that you are polling for.

The receiving side is an HTTPS endpoint that you run. When a notification arrives there, your backend can react to it, for example by updating a job record in your own application. Session status is only an example, since webhooks are for events across Managed Agents resources.